A test engineer runs an agent from the Claude Agent SDK inside a throwaway virtual machine that is wiped after every job. He added a long list of allow rules so it would stop asking about shell commands, and he keeps finding new commands to add.

The `bypassPermissions` mode lets tools run without permission prompts, which removes the need for that list. It is set with `permission_mode="bypassPermissions"` in Python or `permissionMode: "bypassPermissions"` in TypeScript. Two exceptions remain: the actions that no mode auto-approves, and, outside a cloud session, custom tools that his application marks `always_ask`.

This mode should be used with caution. Claude Code approves most calls to tools he never listed in `allowed_tools`, including shell commands and file edits. Deny rules in `disallowed_tools` still block matching calls in this mode, so that option is where he blocks specific tools.